"If we delete this stack, can we just redeploy it next season?" asks a developer whose tax-season FAQ bot used an Amazon S3 bucket created with CloudFormation. For customer-owned storage in Enterprise Frontier Safeguards (EFS, in beta on Claude Platform), a redeploy is not a way back.

Deleting the bucket's stack is how Anthropic's access is removed, as the final step of leaving the bucket. The name to look for is in the deploy command: `anthropic-storage-<RoleDigest>`, or `anthropic-storage-<organization ID>` if the setup uses fixed role names. The bucket and its key both survive the deletion.

Deploying the template again afterward doesn't restore Anthropic's access. A team that has deleted the stack and wants the bucket for a workspace again should contact its Anthropic account team before selecting it.